In a collaborative screenwriting tool, Claude's suggestions appear in a side panel while they are being generated. The developer wants to tag the panel with the reply's identifier and create an empty text area before any words show up.

The opening events of a streamed Claude Messages API response (a request with `"stream": true`, answered in Server-Sent Events) supply both. `message_start` carries the `message` object, which includes an `id` like `msg_...` and `"type":"message"`. After it, `content_block_start` opens a content block, giving the block's `index` and an empty `content_block`.

```
event: message_start
data: {"type":"message_start","message":{"id":"msg_...","type":"message",...}}

event: content_block_start
data: {"type":"content_block_start","index":0,"content_block":{"type":"text","text":""}}
```

The tool takes `message.id` from the first event for its tag. On the second, it creates a text area for `index` 0, with nothing to display yet because `text` is an empty string.